Setting `chatTabEnabled`, `chatAdvancedFileAnalysisEnabled`, or `coworkTabEnabled` to `false` in a Claude Desktop profile, the configuration an organization deploys to its devices through MDM, does not change one particular default. In current versions of Claude Desktop, the feature that starts out enabled regardless of a `false` value on any of those three keys is Unified Claude.